The opt-in to Amazon Bedrock's zero data retention (ZDR) program for end customers applies to a whole AWS account. From then on, ZDR covers everything that the account sends to the models in AWS's program, whoever the request is for. Because ZDR may be offered only to eligible business customers, keep a second account, one you don't opt in, for customers who aren't eligible and for your company's own usage. Finish moving all of that traffic out before you opt in.